A tour operator's itinerary tool sends a seven-day trip plan to Claude Sonnet 5 with the note "Turn Day 1 into a bulleted schedule with the times in bold." Day 1 comes back exactly as requested, and Days 2 through 7 remain in paragraphs. The developer had assumed that the first day would serve as a pattern for the rest.

Claude Sonnet 5 takes prompts literally and explicitly, and the tendency is strongest at lower levels of effort, the parameter that trades intelligence against token spend. An instruction about one item is not silently carried over to other items. To have it applied broadly, the prompt must state how far it reaches:

```text
Apply this formatting to every section, not just the first one.
```

For the itinerary, the developer writes that the bulleted schedule applies to all seven days.